# What a retry costs with Resumable Messages

A resuming request in Resumable Messages (beta, Claude API) sends a token to continue an unfinished turn. Sending it twice is often correct, but it has consequences. Each retry that the API serves is billed, produces new output, and can run server tools another time. If a stream failed partway, the new output that it displayed should be removed.

**Unchanged resends.** The same request and token go out again after a 429, a 5xx, a 529 coded `resumption_token_check_unavailable`, a stream `error` event, or a missing response. Errors with a `thread_` code follow the thread error steps instead.

**Corrected resends.** A 400 with a `resumption_` code needs its own fix, and two codes keep the token alive:

| Code | What went wrong | What to send |
| --- | --- | --- |
| `resumption_token_invalid` | Malformed token, or one Anthropic didn't issue | The token, unchanged |
| `resumption_request_changed` | A field, beta header, user profile or block differs from what the token allows, or `max_tokens` is too low; key order can count | The corrected request, same token |

**No usable token.** Three choices remain. Resending an earlier resuming request with its token and blocks works until that token expires; the later responses are discarded, and server tools can run again. Starting again means no token, none of the turn's blocks, and a display cleared of the turn's output. Asking Claude to continue means preparing the turn and adding a `user` message after the complete blocks. Stops with `end_turn` or `tool_use` have separate steps.